**Q: My Zoom Linux recorder leaves me with video.yuv and audio.pcm. I believe the audio should go into FFmpeg as 32 kHz mono. Is that correct?**

Yes, that matches the recording bot in the Zoom plugin's Meeting SDK Linux guide, which merges the two files as a post-processing step:

```bash
ffmpeg -video_size 1280x720 -pixel_format yuv420p -f rawvideo -i video.yuv -f s16le -ar 32000 -ac 1 -i audio.pcm -c:v libx264 -c:a aac -shortest output.mp4
```

The flags `-f s16le -ar 32000 -ac 1` describe the audio input as 16-bit little-endian PCM at 32 kHz with one channel. The video input is read as raw 1280x720 `yuv420p`. The result, `output.mp4`, is encoded with libx264 for video and AAC for audio. The guide's C++ code runs the command through `system(...)`.